A freelancer is quoting a fixed price for a bakery chain's allergen-label drafting tool built on the Claude API. The draft quote has no maintenance line, on the assumption that the chosen model ID will keep answering forever.

That assumption does not hold on Claude Platform. Anthropic regularly retires older Claude models as safer and more capable ones launch, and it currently does so to ensure capacity for new model releases. Applications that rely on Claude models might therefore need occasional updates to keep working, since requests to a retired model fail.

The freelancer adds a recurring maintenance item to the quote: check Anthropic's deprecation listings for the model in use, test the tool on a newer model when a deprecation appears, and update the code to the recommended replacement before the retirement date.